**`client_id` in a `user_oauth` profile**

`client_id` changes how the Anthropic SDK treats a `user_oauth` configuration profile. When the field is present, the SDK expects the file to hold a refresh token and refreshes the access token on its own. That conflicts with the Linked billing rule (Claude Platform OAuth, beta) that an agent sandbox never receives the refresh token. The sandbox's profile therefore drops the field:

```json
{
  "version": "1.0",
  "authentication": {
    "type": "user_oauth"
  }
}
```